**Q: We use Claude Code through Vertex. When did fast mode show up there, and will my request just fail if Vertex won't run it fast?**

Fast mode on Vertex was added in Claude Code 2.1.322, for three regions: global, us and eu. A refusal of fast mode is handled with a fallback. If Vertex refuses fast mode, Claude Code falls back to standard speed. So with 2.1.322 in one of those three regions, you get fast mode where Vertex accepts it and standard speed where it doesn't.